Entries in `allowed_hosts`, the list of reachable hosts for a Claude Managed Agents (beta) cloud environment with `limited` networking, follow two matching rules. A bare hostname matches that exact host and nothing else, so `example.com` does not match `www.example.com`. A wildcard such as `*.example.com` matches every subdomain of `example.com`, yet it leaves out `example.com` itself. This Python `networking` value covers both the domain and its subdomains:

```python
"networking": {
    "type": "limited",
    "allowed_hosts": ["example.com", "*.example.com"],
}
```